Tomás is a student building his first web app with Claude Code. A step he expected to happen never happens, and the session shows a line that begins like this:

```
Claude Code did not run this command
```

His first instinct is to paste those words into a search engine and hunt for one universal answer. The useful information is already on his screen. In Claude Code, this message is followed by a colon, and the text after the colon gives the reason the command was not run. Tomás should read that reason and follow any fix that it names. This advice holds in the CLI, the Desktop app and cloud sessions, because all three wrap the same Claude Code CLI.